# Teacher plan and student worksheets compared: ELA output of `k12-lesson-differentiation`

For an English language arts lesson, the `k12-lesson-differentiation` skill in anthropics/k12-teacher-skills produces one teacher plan and three student materials, one for each tier.

| | Teacher plan | Student materials |
|---|---|---|
| IDs | `teacher_plan` | `worksheet_group_a`, `worksheet_group_b`, `worksheet_group_c` |
| Teacher notes, look-fors, rationale | Rationale appears in two "Why this works" sections, each on one specific tier design choice | None |
| Anchor activity | `from_shared: anchor_activity` plus one teacher-only line on when to deploy it and why it requires genuine ELA thinking | The same task, under "If you finish early" |
| Universal Design for Learning (UDL) | With no specific learner needs given, the header says UDL defaults were applied: sentence supports and vocabulary support across all tiers | Vocabulary glossary, sentence frames, anchor task and open-ended reflective prompt on all three (rubric O5) |

The plan has one fixed sequence. A header giving the verbatim standard, grade, strand (RL/RI/W/SL/L), duration, curriculum and learner needs precedes Learning Objective, Differentiation Overview, Tier Design, Formative Check, Anchor Activity, Flexible Grouping, the two "Why this works" sections and Next Steps. The objective is preserved from the original lesson and applies to every tier alike.

The shape of a worksheet depends on the lesson's strand. Reading lessons yield a reading guide with text excerpts if needed, annotation prompts, comprehension tasks and a response prompt. Writing lessons yield a writing frame with a mentor text excerpt if the lesson has one, a planning organizer and drafting space with scaffolds. Combined lessons put reading tasks before writing tasks, with scaffolds faded according to the skill's rule R7.

The glossary, sentence frames, anchor task and reflective prompt are all pulled from the `shared` content, which makes them identical across tiers by construction.